When a claude.ai usage limit cuts off a Claude Code task, you can leave the session open and let the work resume by itself at the reset time. A status line such as `Continuing automatically at 3:45pm · esc to cancel` tells you when that will happen. Closing the session defeats this, since the wait happens inside it. From Claude Code v2.1.234 onward, interactive sessions signed in with a claude.ai subscription do this by default, and the behavior is known as automatic continue.